`ctrl+l` and `cmd+k` redraw the screen in Claude Code's fullscreen mode as of version 2.1.280. An earlier release, 2.1.260, had made these shortcuts clear the transcript view in fullscreen mode. Version 2.1.280 reverted that change, which returned both keys to the screen-redraw behavior they had before 2.1.260.